Refusal, not passage, is the outcome in Claude Code 2.1.299 when a blocking check fails to complete. Two failures count: the action cannot be delivered to the hook, or the hook's answer cannot be delivered back. A tool may have finished running by then, and in that case Claude Code withholds its result. The change applies to actions that a plugin hook can block.